**`agent.skills` in a Managed Agents session**

`agent.skills` lists the skills of a session's agent in the example response of the Claude API's beta Get Session endpoint. Every entry has `skill_id`, `type` and `version`. An Anthropic skill uses `type: "anthropic"`, while a custom skill uses `type: "custom"` and an ID beginning with `skill_`.

```json
"skills": [
  {
    "skill_id": "xlsx",
    "type": "anthropic",
    "version": "1"
  },
  {
    "skill_id": "skill_011CZkZFNu9hAbo3jZPRgTmx",
    "type": "custom",
    "version": "2"
  }
]
```